**Q: I tested our SFTP box for the Claude Desktop older-servers change and got `Permission denied (publickey)`. Is that a failure? Did I even run the right thing?**

That result is a pass. The check for an SSH or SFTP server, run from your users' network with your server's own name and port, is:

```bash
ssh -o "KexAlgorithms=-diffie-hellman-*,mlkem*,sntrup*" -o "HostKeyAlgorithms=-ssh-dss*,ssh-rsa*" -p 22 git.example.com
```

The server needs no change for chats and tasks if you see a prompt to trust the server or enter a password, a successful sign-in, or `Permission denied` followed by sign-in methods such as `(publickey)`. Rerun it after any server change. The check covers Claude for Government and Claude Desktop on third-party (3P). Hosts for SSH remote sessions have different requirements.